CSV, JSON, XML and YAML are data formats that a Claude Managed Agents (beta) agent can work with once they are mounted in its session's sandbox. Their extensions are `.csv`, `.json`, `.xml` and `.yaml`. A Python `resources` array can mix them:

```python
resources = [
    {"type": "file", "file_id": "file_abc123", "mount_path": "/data.csv"},
    {"type": "file", "file_id": "file_def456", "mount_path": "/config.json"},
    {"type": "file", "file_id": "file_ghi789", "mount_path": "/feed.xml"},
]
```

These four are examples within wider support for any file type.